An engineering lead at an insurer, Tomasz, wonders why he should book an underwriter's afternoon. Agents already pulled the rules out of the legacy premium calculator, and their references to the code were checked. What could a person add?

The code-modernization plugin for Claude Code includes the `modernize-review` command because checked citations do not settle whether a rule is right. Agents mined the business rules, and a second agent checked every citation. Only someone who knows the business, however, can say whether a truncation is intended or a defect, or whether a threshold is still the policy. Tomasz's underwriter is that person. The command puts the judgement-dependent rules from `analysis/$system/BUSINESS_RULES.md` (where `$system` is the system's name) to her and records each answer, so that the plan and the build honor what she decides.